A team that does only trademark work or only copyright work, with no patent practice, is outside the scope of an invention disclosure screen. Anthropic's ip-legal plugin handles that case by having Claude state plainly that the tool is the wrong one and route the user elsewhere. The trigger is what the practice profile records about the practice, and the instruction is part of the `/ip-legal:invention-intake` skill in the claude-for-legal repository.